Finding out what customers are saying, such as which pain points they describe, which objections they raise, which features they request or which competitors they mention, means searching across many calls. Claude can run that search either by keyword or semantically (by meaning) over calls that carry those four labels in advance. The labelling and the search both come from Claap, a sales plugin in the Claude marketplace.